Marcus feeds Claude events from two systems, a build server and an uptime monitor. He plans to stamp an origin label onto every message by hand so that Claude can tell them apart.

That step is unnecessary with Claude Code channels, which are MCP servers that push events into a session (research preview; Team and Enterprise organizations must explicitly enable them). Every event reaches Claude wrapped in a `<channel>` tag, and the tag's `source` attribute is filled in automatically from the server's configured name. The entries he passes in `meta` appear as further attributes. A server named `your-channel` that sends `meta: { severity: 'high', run_id: '1234' }` yields:

```text
<channel source="your-channel" severity="high" run_id="1234">
build failed on main: https://ci.example.com/run/1234
</channel>
```

If Marcus runs one channel server per system, each with its own name, `source` identifies where an event came from.